**After moving to Claude API version `2026-10-21`, can I keep `top_p` and `top_k` if I stick with an older model?**

No. On API version `2026-10-21` the rule applies to every model: a request containing `temperature`, `top_p` or `top_k` returns a 400 `invalid_request_error`, whatever value you give it. Picking an older model doesn't get around it, and swapping `temperature` for one of the other two sampling parameters fails the same way. Remove all three from your request-building code, including any shared defaults that add them silently. This differs from version `2023-06-01`, where the version-level check on `temperature` is that it falls between 0.0 and 1.0.